A developer who opens a pull request (a proposed code change submitted for review) can now have Claude review it and fix it, then return to building. Claude can also give the approval, provided that the team's policy permits approval of that pull request. Anthropic introduced these abilities under the name Claude Ship and listed the announcement among the product updates on its Claude Resources page.